**Q: How does the `linear/` Managed Agents quickstart know which Linear issue to reply to if its bridge holds no state?**

The routing information lives in the session. This Claude Managed Agents app from Anthropic's claude-quickstarts repository is a stateless Bun webhook bridge on Linear's Agent Platform, and it answers `@mentions` and assignments in issues with a comment.

An `AgentSessionEvent` creates a session with the Linear session ID and organization ID stored in session `metadata`. The handler posts a "thought" inside Linear's 10-second window. Later, the `session.status_idled` webhook reads that metadata back and posts the reply.

Installation goes through Linear OAuth with `actor=app`, and the first workspace to install owns the bridge. Pressing Stop in Linear interrupts the running session.